**Undoing a saved connector choice in Slack**

After saving an answer on Claude's personal connector prompt, you might want Claude to go back to asking, or to switch between auto mode and reviewing each result. The available settings are **Ask every time**, which applies before anything has been saved, **Auto mode**, and **Allow with review**. To change among them in Claude Tag, open the Claude app in Slack and select its **Home** tab.